Brief retention of cryptographic hashes and token-count estimates is what lets the Claude API compare one request with the next in cache diagnostics, its feature for explaining prompt cache misses. That fingerprint is held for a short time, while prompts and Claude's outputs are not stored. The feature's standing under zero data retention (ZDR) is qualified eligibility, with restrictions that apply to Covered Models.